Priya has one large refactor of a billing service to finish today. She wants a stronger model to look over Claude's plan for this job only, and she doesn't want to edit a config file and then remember to change it back tomorrow.

Claude Code's advisor tool covers this. The advisor is a second, typically stronger model that Claude consults at key moments in a task. The `--advisor` launch flag sets it for a single session:

```bash
claude --advisor opus
```

For that session Claude Code uses the flag instead of the `advisorModel` setting, and her saved setting stays unchanged. She won't find the flag in `claude --help`, because it isn't listed there.

The advisor is deprecated and turns off in January 2027. It requires the Anthropic API, Claude Platform on AWS, or Claude Models on Google Cloud (Anthropic managed), with v2.1.300 or later on the last two.